**Chat sharing booleans in the Claude Compliance API**

GET `/v1/compliance/organizations/{organization_id}/settings` reports chat sharing through four true/false settings.

- `claude_ai_chat_sharing_enabled` (admin setting "Share chats") says whether members can share chats.
- `claude_ai_chat_org_sharing_enabled` ("Share chats with everyone in your organization") says whether a member can share a chat with the whole organization, unless another restriction prevents it.
- `claude_ai_chat_external_sharing_enabled` says whether chats can be shared with people outside the organization.
- `claude_ai_integration_sharing_enabled` ("Share chats that use connectors") says whether members can share chats in which connectors are used.